**Which thinking blocks can be omitted**

Take a Claude API conversation with Claude Haiku 5.5 holding thinking blocks 1, 2, and 3, with all other content unchanged. Sending 2 and 3, sending 1 and 2, or sending none passes the prefix check that models with preserved thinking run. Sending 1 and 3 fails, because block 3 would now follow block 1 although it was produced after block 2. The API checks each block's predecessor, except for the first block sent, without comparing thinking as content. Resent thinking must form an unbroken run.